At the end of the month, a freelance translator wants to check whether a publisher's payment has arrived and to look over his latest statement. His business banks with Qonto, and he would like to ask the question in plain language instead of scrolling through lists.

The Qonto plugin in the Claude marketplace covers this need. Once Qonto MCP, the connection that brings a Qonto business account into Claude, is connected, Claude can browse three kinds of records: transactions, statements, and bank accounts.

The translator first adds the plugin with "Add to Claude" on its listing, because browsing depends on that connection. He can then ask Claude to look through his transactions for the publisher's payment or to go through a statement with him.